Someone who opens a peer-comparison workbook needs to see right away what it covers, when it was made and how to read its figures. Three rows at the top of the sheet answer that. The first holds the title in the form "[ANALYSIS TITLE] - COMPARABLE COMPANY ANALYSIS". The second names each company with its ticker, separated by "•". The third gives the "As of" period and says all figures are in USD millions or billions except per-share amounts and ratios. This header block is prescribed by comps-analysis, a skill of the Market Researcher agent plugin in Anthropic's anthropics/financial-services repository.